SigV4 authentication for Claude Platform on AWS signs requests with AWS credentials, configured by a method that the SDK supports. The AWS default credential provider chain includes:

* Environment variables: `AWS_ACCESS_KEY_ID`, `AWS_SECRET_ACCESS_KEY`, `AWS_SESSION_TOKEN`
* The shared credentials file, `~/.aws/credentials`
* The shared config file, `~/.aws/config`, including SSO and `credential_process`
* Web identity (`AWS_WEB_IDENTITY_TOKEN_FILE` and `AWS_ROLE_ARN`) for IRSA and GitHub Actions
* ECS container credentials
* The EC2 instance metadata service (IMDS)

Confirm that the credentials work with this command:

```bash
aws sts get-caller-identity
```